**Making a plugin follow its marketplace default again**

A plugin in a Claude Enterprise organization may have stopped following the default installation setting of its marketplace. That happens once someone gives the plugin its own value for the whole organization. To restore inheritance through the Plugins API, take that value away, and the plugin goes back to the marketplace default. The item to remove is the plugin's organization-wide installation setting, and the endpoint for removing settings is `DELETE /v1/organizations/plugins/{plugin_id}/installation_settings/{target}`.